# Decision Guide: Which MCP Primitive Fits the Job?

Primitives in the Model Context Protocol (MCP) describe what clients and servers can offer one another: which kinds of contextual information reach an AI application, and which actions can be performed. In protocol version `2026-07-28`, servers can expose three core primitives (tools, resources and prompts), and clients can expose elicitation. These questions help a server author pick one.

**Should the AI application do something?** Expose a *tool*. Tools are executable functions that the application invokes to perform an action, such as a file operation, an API call or a database query. The client runs one with `tools/call`.

**Should the AI application know something?** Expose a *resource*. Resources are data sources that supply context, for example file contents, database records or API responses. The client retrieves one with `resources/read`.

**Should an interaction with a language model follow a repeatable structure?** Expose a *prompt*. Prompts are reusable templates, such as system prompts or few-shot examples, and the client fetches one with `prompts/get`.

**Does the server need something from the user?** Use *elicitation*. This primitive is exposed by the client, and it lets the server ask the user for more information or for confirmation of an action. The server makes the request with `elicitation/create`, delivered through the Multi Round-Trip Requests pattern, which is how MCP servers request input from a client.

| Need | Primitive | Exposed by | Method |
|---|---|---|---|
| Perform an action | Tool | Server | `tools/call` |
| Supply data | Resource | Server | `resources/read` |
| Structure a model interaction | Prompt | Server | `prompts/get` |
| Ask the user | Elicitation | Client | `elicitation/create` |

Files show the difference between the first two rows: operating on a file is a tool, while offering its contents as context is a resource.